**Are all beta features open to everyone once I subscribe through Google Cloud Marketplace?**

Not all of them. Some beta features are open only to selected organizations, and on Claude Models on Google Cloud (Anthropic managed) the access has to belong to the Anthropic organization that setup creates for your Google Cloud project. That organization is separate from any Anthropic organization your company already has, including a Claude Enterprise organization, so it needs its own access to use one of these restricted betas. A few betas aren't supported on this offering at all: linked billing, workload authorization grants, and signing in with Claude.